**Atlar and its connector for Claude**

Treasury work is the management of a company's cash: knowing what is held in which bank account, making payments and forecasting what will come in and go out. Atlar is a software platform for this work. Its listing in the Claude marketplace describes it as the AI-native treasury platform for finance teams and says that it unifies five functions: cash management, payments, forecasting, bank reconciliation and investments. According to the listing, it does so across 100+ countries of bank and ERP connections, where ERP stands for enterprise resource planning.

The Atlar connector links Claude to the platform so that Claude can query a user's live Atlar data. The listing sums this up as querying accounts, balances, transactions and forecasts directly from Claude. Its longer set of examples covers bank accounts, balances, cash flows, transactions, payments, forecasts and treasury policies.

Access through Claude is governed in the same way as access within the platform. The listing states that the connector's queries carry the same role-based permissions and audit trail as inside Atlar itself. Role-based permissions tie what a user may access to that user's role, and an audit trail is a record of activity.

Claude reaches the data through named tools that the connector supplies. Three of them are analytics tools: `analytics_describe_dataset`, `analytics_raw_data` and `analytics_statistics`. Two more are forecasting tools, named `cashflow_forecast` and `forecast`, which correspond to forecasting as one of the platform's five functions.